**Someone else may have settled the call while you were offline**

On returning to a paused Claude Managed Agents (beta) session, don't assume each listed call needs you. If the call's session thread has terminated, or holds an `agent.tool_result` or `user.custom_tool_result` for it that didn't come from you, leave the call alone. A value of `ask` is no proof that approval is missing, since approved calls keep it; search the events for your own `user.tool_confirmation`. The candidates come from the latest `session.status_idle` event, in `stop_reason.event_ids`, a list that async tools can leave incomplete.